**Estimates aren't good enough for me. Exact token total for a text on Claude: what do I use?**

Use token counting, and run it with the same Claude model that your application is going to call. Matching the model is part of getting the right answer, because the number of characters in a token depends on the model and on the language of the text. Claude 4.7 and later models and Claude Mythos Preview, for instance, have a newer tokenizer that produces approximately 30 percent more tokens than earlier models for the same input. A count taken on an earlier model is therefore not the exact count for Claude 4.7, and arithmetic based on character length only gives you an estimate.